A bootcamp instructor, Wei, has students building agents with the Claude Agent SDK. He wants each student to come away with a short verdict on their project, plus advice that they can trace back to an authoritative reference.

The verification agents in the Agent SDK Dev plugin report in that form. After checking an application, they give it one overall status out of three: PASS, PASS WITH WARNINGS or FAIL. Alongside the status come specific recommendations that reference the official SDK documentation. A student whose project receives PASS WITH WARNINGS, for example, can read the recommendations and follow them to the documentation. Students get this report by asking Claude to "Verify my Agent SDK application" after development, whether they built in TypeScript or Python.